Before shipping a translation-file checker for a travel booking site, the engineer wants to be sure that the shell-command feature she is wiring into Claude is the up-to-date release and not an experimental preview.

On Claude Platform the bash tool, which lets Claude request shell commands for an application to run, has the status stable. Its current version identifier is `bash_20250124`, and that string goes in the `type` field of the tool definition. No beta header is needed for this version. In the Python SDK the definition sits in the `tools` list:

```python
client = anthropic.Anthropic()

response = client.messages.create(
    model="claude-opus-5-6",
    max_tokens=1024,
    tools=[{"type": "bash_20250124", "name": "bash"}],
    messages=[
        {"role": "user", "content": "List the translation files in the current directory."}
    ],
)
```